**Q: Am I right that `analyze_multiome` picks variable genes differently depending on whether I give it a batch column?**

You are. The function, from the MultiVI reference of the scvi-tools skill in the bio-research plugin (anthropics/knowledge-work-plugins), branches on `batch_key` when choosing highly variable genes (HVGs):

```python
if batch_key:
    sc.pp.highly_variable_genes(
        adata_rna, n_top_genes=n_top_genes,
        flavor="seurat_v3", layer="counts", batch_key=batch_key
    )
else:
    sc.pp.normalize_total(adata_rna, target_sum=1e4)
    sc.pp.log1p(adata_rna)
    sc.pp.highly_variable_genes(adata_rna, n_top_genes=n_top_genes)
    adata_rna.X = adata_rna.layers["counts"].copy()
```

With a batch column, selection uses the `seurat_v3` flavor on the `counts` layer and passes the batch key along. Without one, the function normalizes to a target sum of 1e4, log-transforms, selects HVGs, and then copies the saved counts from `layers["counts"]` back into `adata_rna.X`.